**Q: My launcher script kicks off Claude Code and then exits, which I assumed was the clean way to do it. Agent view says "must exec, not daemonize". What does it want from me?**

Claude Code expects the launcher to turn into Claude Code, so starting it and then exiting doesn't work. The value of `CLAUDE_CODE_PROCESS_WRAPPER` has to be an absolute path to an executable whose last step is this call:

```sh
exec "$@"
```

That line replaces the launcher's process with the command it was handed. When a launcher starts but exits without replacing itself with Claude Code, the session it was starting fails. The session's row in agent view then says the launcher `must exec, not daemonize`, and whatever the launcher printed appears after that phrase.